**Q: I'm new to AWS config files. What should the profile look like if Claude Desktop reaches Bedrock through IAM Identity Center?**

It has two blocks. For Claude Desktop on 3P (third-party inference) with Amazon Bedrock, an IAM Identity Center named profile looks like this:

```ini
[profile claude-desktop]
sso_session = corp
sso_account_id = 123456789012
sso_role_name = ClaudeDesktopAccess
region = us-west-2

[sso-session corp]
sso_start_url = https://d-xxxxxxxxxx.awsapps.com/start
sso_region = us-east-1
sso_registration_scopes = sso:account:access
```

The profile block holds the account ID, role name and region, and its `sso_session = corp` line names the second block. The session block holds the AWS access portal URL, the Identity Center region and the registration scope. Replace the example account, role, URL and regions with your own values. Then set `inferenceBedrockProfile` to the profile name, which is `claude-desktop` here.